**Claude builds Excel files for me all the time, but after it looked at my linked accounts it wouldn't make one. Code execution is on. Bug?**

That matches a known restriction. After Claude uses your linked accounts in Personal Finance in a chat, it may not be able to run code, make Word, Excel, PowerPoint or PDF files, or publish an artifact there. The trigger is Claude's use of the linked accounts in that conversation, so you can hit the limit even with code execution and file creation enabled.

Some output remains available in that chat. Claude can still write plain text files such as .csv, .md and .html, and it can display text and tables inline. A .csv is the closest stand-in for the spreadsheet you wanted.